**Questions and answers: when code generation from Zoom's OpenAPI specs fails**

The answers below come from the OpenAPI reference in the partner-built Zoom plugin for Claude (anthropics/knowledge-work-plugins).

*Why might a generator report errors?* The plugin warns that Zoom's OpenAPI specifications have known issues that may cause errors during code generation, and it names four: enum type mismatches, missing required fields, invalid syntax and outdated endpoints.

*What is the workaround for each?* Mismatched enums are corrected by manually fixing the integer/string enum definitions. Required fields that are missing get added to the generated models. Invalid syntax is dealt with earlier, by validating and fixing the JSON before generation. For new endpoints, the generated client is supplemented with manual API calls.

*What does a client look like without generation?* Zoom Rivet, Zoom's official API client library, is imported from `@zoom/rivet`. The plugin's TypeScript example builds it from an account ID, a client ID and a client secret held in environment variables.

```typescript
import Zoom from '@zoom/rivet';

const zoom = new Zoom({
  accountId: process.env.ZOOM_ACCOUNT_ID,
  clientId: process.env.ZOOM_CLIENT_ID,
  clientSecret: process.env.ZOOM_CLIENT_SECRET,
});

const users = await zoom.users.list();

const recordings = await zoom.cloudRecordings.list({
  userId: 'me',
  from: '2024-01-01',
  to: '2024-01-31',
});
```

*Which operations does the Rivet example show?* It lists users, fetches recordings between two date strings, and creates a meeting. Creating a meeting uses `zoom.meetings.create`, with `userId: 'me'` and a `body` object holding `topic: 'My Meeting'`, `type: 2` and `duration: 60`.